# Worked example: sharing a Claude Code marketplace with a team

Priya maintains a plugin marketplace for Claude Code, a directory whose `.claude-plugin/marketplace.json` file lists her team's plugins. She has been testing it locally under the name `my-marketplace`, and `my-first-plugin` now installs from it on her laptop. A successful local install is the point at which a marketplace is ready to push to a git host.

**Renaming first.** Before pushing, she reconsiders the top-level `name`. A Claude Code user can't have two marketplaces with the same name, and `my-marketplace` is something any author might choose. She changes it to a value specific to her group:

```json
"name": "acme-platform-plugins"
```

**Pushing.** She pushes the marketplace directory to a GitHub repository, `acme/claude-plugins`.

**Registering.** For a GitHub repository, each teammate runs the add command in their shell with `<owner>/<repo>`:

```bash
claude plugin marketplace add acme/claude-plugins
```

The same command also accepts the repository URL.

**Installing.** Teammates then install a plugin by name. The install id is the plugin's entry name, then `@`, then the marketplace name:

```bash
claude plugin install my-first-plugin@acme-platform-plugins
```

**What changed for her users.** On Priya's laptop, where the marketplace was added from a local directory and the plugin had a relative-path `source`, Claude Code read the plugin's files where they sat. Her teammates install from a marketplace hosted in a git repository, so each of them gets a copy of the plugin in the plugin cache. The same is true of a marketplace hosted at a URL.